A `redacted` block is the placeholder, `{"type": "redacted"}`, that Claude Managed Agents (beta) shows clients in place of advice from some advisor models, the models an agent consults for guidance. Clients should handle both `text` and `redacted` blocks, because a model's policy can change with no change to the API. Advisor thinking is never surfaced. Clients can't send `redacted` blocks themselves: an event containing one is rejected with a 400 validation error. Advisors are unavailable on Amazon Bedrock.